A developer portal's Q&A bot highlights the passage behind each answer. Someone asks about rate limits, and the highlight covers the entire API guide, because the guide was sent as one long string.

With `search_result` blocks in the Claude API, citations point at whole text blocks in the `content` array, so a single block means every citation returns the full text. Breaking long content into logical blocks gives Claude finer citation boundaries:

```json
"content": [
  { "type": "text", "text": "Authentication: All API requests require an API key." },
  { "type": "text", "text": "Rate Limits: The API allows 1000 requests per hour per key." },
  { "type": "text", "text": "Error Handling: The API returns standard HTTP status codes." }
]
```

A citation of the rate limit block then has `start_block_index` 1 and `end_block_index` 2, and its `cited_text` holds exactly that block's text, which the portal can highlight alone.